**Our HTTP middleware stamps `x-api-key` and `anthropic-workspace-id` on every Claude call. Can it stay as is for Claude Models on Google Cloud (Anthropic managed)?**

No, drop both headers for this offering. A request to Claude Models on Google Cloud (Anthropic managed) departs from a Claude API request in three places:

| | Google Cloud (Anthropic managed) | Don't use |
| --- | --- | --- |
| Base URL | Project-scoped URL on `claude.googleapis.com` | `https://api.anthropic.com` |
| Authentication | `Authorization: Bearer` with a Google access token | `x-api-key` |
| Workspace | Workspace ID inside the URL | `anthropic-workspace-id` |

The workspace base URL is `https://claude.googleapis.com/v1/projects/{project}/locations/global/workspaces/{workspace}/invoke`. Your middleware should therefore attach a Google access token and route to that URL. It can keep setting `anthropic-version` and `anthropic-beta`, which work as they do on the Claude API.